**Q: Legistry has a create_zahlung tool, so Claude can pay my suppliers through it, right?**

No. Legistry does not execute bank transfers; its listing in the Claude marketplace says so directly: "Legistry führt keine Überweisungen aus." With the Legistry connector, payments (Zahlungen) are only recorded as bookings taken from bank statements. Claude can therefore enter a payment that appears on a statement into the books of your GmbH or UG, but it cannot move money to a supplier through Legistry. The presence of `create_zahlung` in the tool list doesn't alter that limit, and Claude asks your permission before any change it makes.